**Can the eval see the improvement you hope for?**

Developers usually build an eval for a Claude app to learn whether a change helped, such as a model migration, a rewritten prompt or a new tool. Whether the eval can show that depends on how large the hoped-for change is relative to the background variation in scores. Make this comparison before launching the full run, using the variation observed in the initial pilot run. That variation is the pilot's noise floor.